**Checking whether Claude Code can reach an MCP server**

After registering a local MCP server, which supplies tools for Claude to call, you can verify the connection before sending any prompt. A healthy entry reads like `quickstart: http://localhost:3000/mcp (HTTP) - ✔ Connected`, while an error calls for a look at the terminal hosting the server to confirm that the process (such as `node server.mjs`) hasn't stopped. Claude Code produces these statuses by connecting to every registered server in its list when you run:

```bash
claude mcp list
```